**A conversation between two engineers about a model routing table**

Priya and Tomas are building a research assistant on the Claude API, and each kind of job needs a model ID.

**Tomas:** We have four job types: tagging snippets, answering in the chat panel, editing code across a repository, and literature surveys that run for a long time.

**Priya:** Tagging has to be quick and cheap. Claude Haiku 5.5, `claude-haiku-5-5`, is the model for fast, cost-effective tasks. It follows Claude Haiku 4.5, `claude-haiku-4-5-20251001`.

**Tomas:** The chat panel needs speed and intelligence together.

**Priya:** That describes Claude Sonnet 5.6, `claude-sonnet-5-6`, the successor to Claude Sonnet 5.5, `claude-sonnet-5-5`.

**Tomas:** Should repository edits go to the most expensive model?

**Priya:** I would start with Claude Opus 5.6, `claude-opus-5-6`. It's the recommended default for most work, and that includes complex agentic coding. The previous Opus model is Claude Opus 5.5, `claude-opus-5-5`.

**Tomas:** Then where does Claude Fable 5.2 fit?

**Priya:** `claude-fable-5-2` is the step up for the hardest long-running agentic and research tasks. Its pricing is 2x that of Opus 5.6, so I'd give it only the toughest surveys.

**Tomas:** Is there anything to confirm before the first call?

**Priya:** Data retention. Opus 5.6 and Fable 5.2 require 30-day retention, although some organizations qualify to use them with zero data retention, or ZDR. The two Sonnet models and the two Haiku models that I named don't have that requirement. An organization that has a ZDR arrangement or uses a cloud platform should check the model-specific requirements first, because the Claude API returns a 400 error when the configuration doesn't meet them.